**API connection or certificate errors in a Claude Desktop SSH session**

A Claude Desktop SSH session may report `Claude Code on <host> couldn’t verify the API connection’s certificate` or `The connection from <host> to the API failed`, with your host's name in place of `<host>`. If the remote machine runs Linux and requires a proxy or a CA certificate, define the proxy and CA variables on that machine. Add them alongside the existing keys, without removing any, in the remote file `~/.claude/settings.json`.